**I thought having a Google account in our organization was all it took, but Claude Desktop gives me HTTP 403 with Claude Models on Google Cloud (Anthropic managed). Why?**

A Google account alone isn't sufficient: each person or service account that connects needs the `roles/claude.user` role on the Google Cloud project. For an HTTP 403 in Claude Desktop on 3P with this provider, run through three checks:

1. The configured project ID is correct.
2. `claude.googleapis.com` is enabled on that project.
3. The account that connects holds `roles/claude.user` on that same project.

The role is granted on the project and covers every Claude workspace in it.